**`holdToasts` in `$.ui.open` (Claude Code mods)**

`holdToasts: true` tells Claude Code to keep toast notifications from appearing over a mod's pane when that pane is a dialog the user answers and leaves. In the terminal, the hold lasts while the pane is the one showing, and a toast raised in that time waits until the hold ends. It covers other mods' toasts and Claude Code's own short-lived notifications as well as the mod's `$.ui.toast` calls. Leave the field off a pane that stays open, so the user keeps seeing them.

```javascript
await $.ui.open({ id: 'confirm', title: 'Confirm', holdToasts: true })
```